TTFT and time to first visible output stop at different moments in a Claude API response. TTFT, time to first token, ends as soon as the response starts, and a thinking token is enough to end it. Time to first visible output keeps running until something arrives that a person or the application can use. When the model thinks first, that usable output can come many seconds after TTFT, so one figure cannot stand in for the other.